The Skills Over MCP Working Group coordinates with projects outside the Model Context Protocol (MCP) as well as with other MCP groups. These external projects include the Agent Skills spec at agentskills.io, FastMCP, and PydanticAI. For the Agent Skills spec, the charter names two topics of coordination: content format and well-known URI discovery.